**`--git-host-rewrite` and `--git-ssh-rewrite`**

These two flags belong to the runner of a Claude Code self-hosted environment, the process you deploy inside your network to run cloud sessions (public beta on Team and Enterprise plans). Both are repeatable, and both change a repository URL before the runner clones it. The URL they act on comes from the control plane as HTTPS with your git host's hostname. With GitHub Enterprise, that hostname is the one configured for the GitHub Enterprise integration on claude.ai. When rewriting the URL is not enough and you want full control over checkout, use a `checkout` lifecycle hook instead.